**With an aggressive tool clearing setup on the Claude API, could a call I answered as still running get swept out?**

No. In context editing, the beta Claude API feature enabled by the `context-management-2025-06-27` header, tool result clearing (`clear_tool_uses_20250919`) leaves alone any tool call that you answered with `status: "running"`. The results of such a call are protected as well.

This holds for every configuration option of the strategy. A low `trigger` (the activation threshold), a small `keep` (the number of recent tool use/result pairs retained), a `clear_at_least` token minimum, or an enabled `clear_tool_inputs` (which normally removes call parameters too) will not clear that call or its results. You don't have to add the tool to `exclude_tools`, the list of never-cleared tool names, to get this protection.